# Team standard: syncing the MCP tunnel Application in Argo CD

This standard governs edits to a Claude Enterprise MCP tunnel that Argo CD deploys to Kubernetes.

## Rule 1: Classify the change before touching the Application

* **Research preview tunnel.** Open the tunnel's page in claude.ai. A **Beta** badge, a **Beta token**, or a missing **Connect tokens** section marks a research preview tunnel. Read the guidance on upgrading from research preview first.
* **New release.** Begin with the upgrade procedure. It verifies and prepares the release, then hands off to the deploy steps.

## Rule 2: Set a new chart only after the upgrade's checks pass

| Argo CD version | How the chart is set |
|---|---|
| 3.1 or later | The chart's digest in `targetRevision` |
| Earlier | The exact version, from a copy of the verified chart in a registry that the team controls and that has immutable tags |

## Rule 3: Check network edits before the sync

Changes to the egress policy, or to any other `networkPolicy` value, do not wait for new pods. They apply immediately to the pods already running. An incorrect egress rule severs their connections ahead of any rollout check.

## Rule 4: Edit, sync manually, then watch

Change the values in the Application and start a manual sync. Run these two commands in order, which assume the install name `mcp-tunnel`:

```bash
kubectl -n mcp-tunnel rollout status deployment/mcp-tunnel
kubectl -n mcp-tunnel get pods -l app.kubernetes.io/component=gateway
```